Edit access to a document is all it takes to remove or change its Microsoft Purview sensitivity label, which exists only as text in the file. Two practices follow for the beta file checks in Claude Enterprise Inference hooks. The AI security server shouldn't treat a missing label as enough grounds for an allow verdict, and the organization should run its own labeled files through the check before trusting it. Even so, a sensitivity label rule stops slips, not a member who sets out to bypass it.